**Conditional hook execution**

Conditional hook execution, as described in the advanced reference of plugin-dev's hook-development skill, means that a Claude Code hook script decides what to do from its environment or context. One example validates only in CI: when `$CI` is empty, the script prints `{"continue": true}` and exits 0. A second example skips detailed checks when `$USER` is `admin`. The listed use cases are different behavior in CI versus local development, project-specific validation and user-specific rules.

```bash
#!/bin/bash
# Only run in CI environment
if [ -z "$CI" ]; then
  echo '{"continue": true}' # Skip in non-CI
  exit 0
fi

# Run validation logic in CI
input=$(cat)
# ... validation code ...
```